**Where to choose how Claude Code handles AGENTS.md**

Putting a plugin option in a project's `.claude/settings.json` has no effect, because Claude Code does not read plugin options there. The places that work are managed settings, `--settings`, and the user settings file `~/.claude/settings.json`, with an entry such as:

```json
{"pluginConfigs": {"agents-md@builtin": {"options": {"instructionFiles": "claude-md-and-agents-md"}}}}
```

Without editing JSON, a person can pick among the four modes in the "Project instructions" row of `/config`, which is the option of the built-in agents-md plugin.